`client`, `params` and `message` are the three variables that carry the Anthropic Java SDK quickstart from setup to response. `client` comes from `AnthropicOkHttpClient.fromEnv()`. `params` is the built `MessageCreateParams`, selecting `claude-opus-5-6` with a max-tokens value of 1000 and one user message. `message` is the `Message` returned by the Claude API. All three are declared inside `static void main()` in `QuickStart.java`, and the project needs JDK 25 or later.

```java
static void main() {
    var client = AnthropicOkHttpClient.fromEnv();

    var params = MessageCreateParams.builder()
        .model(Model.CLAUDE_OPUS_5_6)
        .maxTokens(1000)
        .addUserMessage("List two facts about octopuses.")
        .build();

    Message message = client.messages().create(params);
}
```